**Q: My instinct after a failed install is to wipe everything and start clean. Should I `rm -rf data/` before retrying MCP tunnel setup with a setup token (Claude Enterprise, Docker Compose)?**

Don't delete it. When the setup component fails with a setup token, keep `data/`, correct the setup error, and run the same command again:

```bash
(
  printf 'Setup token: '; read -rs API_TOKEN; echo
  export API_TOKEN
  docker compose run --rm -T -e API_TOKEN setup </dev/null
)
```

The `data/` directory is where setup writes its certificate authority (CA) and the proxy's server certificate, and setup keeps a CA that it finds there. You can tell that a run succeeded when its log ends with `init completed successfully`. The setup token option relies on the tunnel certificate API, which is in beta.